Anyone operating a tunnel from claude.ai to private Model Context Protocol (MCP) servers should plan for expiry by keeping track of when tokens and certificates run out. Two tokens are involved, one for connecting (the connect token) and one for setup (the setup token). Alongside them are the server certificate of the proxy and the certificate authority (CA) that signs it. Claude Enterprise MCP tunnels call these four the tunnel credentials.